`run_select_query` is the query tool of the ClickHouse connector for Claude, which connects Claude to ClickHouse Cloud databases. The connector runs SQL queries against a user's ClickHouse Cloud data, and its Claude marketplace listing says the user gets "instant analytical answers". One condition applies to this SQL: the queries are read-only.

```
run_select_query
```